**Onboarding memo: what to read before writing your first Claude API prompt**

Welcome to the team. Before you edit a production prompt, work through Anthropic's "Prompting best practices" guide. It is the prompt engineering reference for current Claude models, including Claude 4.6 and later models and Claude Haiku 4.5.

*Start with your model.* Eleven models have a prompting page of their own, which describes where that one model behaves differently and what to change in a prompt:

- Claude Fable 5.2, Fable 5.1 and Fable 5
- Claude Sonnet 5.6, Sonnet 5.5 and Sonnet 5
- Claude Opus 5.6, Opus 5.5, Opus 5 and Opus 4.8
- Claude Haiku 5.5

If your service calls one of these models, its page comes first in your reading.

*Continue with the general techniques.* They span general principles, output and formatting, tool use, thinking, agentic systems, and capability-specific tips. You can apply them to any current Claude model, with one exception. When a technique names a particular model, regard it as measured on that model. Advice that names Claude Opus 5, for instance, needs a run against our own evaluations before it goes into a Claude Sonnet 5 prompt.

*Use the migration considerations for inherited prompts.* This third part of the guide explains what to change in prompts that were written for earlier model generations.

One habit helps on every current model. Picture Claude as a brilliant employee who started this morning and has no context on our norms or workflows. Results improve as your explanation of what you want becomes more precise. To check a draft, hand it to a teammate who has minimal context on the task and ask that person to follow it. A prompt that would confuse them will confuse Claude as well.